The IT lead at a web agency has been posting reminders in the team chat that ask everyone to stick to the lighter models in Claude Code. Reminders get missed, and he wants a rule that holds without nagging.

Claude Code's `availableModels` setting does this. Administrators put it in managed or policy settings, and it acts as an allowlist of the models that users can select. To allow the Sonnet and Haiku families, he writes:

```json
{
  "availableModels": ["sonnet", "haiku"]
}
```

After that, Claude Code hides excluded models from the `/model` picker and rejects a `/model` switch to a blocked model with an error. On Amazon Bedrock, Google Cloud's Agent Platform and Microsoft Foundry, availability fallback can still choose a replacement outside a prefix-matched list unless he also sets `enforceAvailableModels` in managed settings.